**How do I pass my API key when creating a Bundle Domain for Claude Tag?**

Pass it as a bearer token in the `Authorization` header. The Claude API's curl example for the beta Create Bundle Domain endpoint, which adds an allow or block network rule to a Claude Tag Bundle, authenticates like this:

```bash
-H "Authorization: Bearer $ANTHROPIC_API_KEY"
```

Keep the double quotes around this header so the shell substitutes the value of `$ANTHROPIC_API_KEY`. The fixed headers in the same example, such as `'anthropic-beta: experimental-claude-tag-2026-10-21'`, use single quotes. The endpoint can return HTTP 403 with `error.details.error_code` values that concern the key, including `api_key_scope_missing` and `organization_level_scoped_api_key_required`.